**Why does the Claude Code rewind menu list file changes under a prompt where Claude only ran shell commands?**

The count under each prompt in the `/rewind` menu covers changes to files that Claude had already edited with its file editing tools, whatever made those changes. It doesn't matter whether an editing tool or a shell command was responsible during that particular turn.

Suppose Claude edited a source file early in the conversation, and a later prompt led it to run a shell command that modified the same file. That later prompt lists file changes too. Files that only Bash commands ever changed are a different case: Claude Code doesn't track them, and rewinding leaves them as they are.